Which credential works when a Console Admin API key can't set a workspace's human review or External Storage, change an OpenTelemetry destination, or send a `data_controls` request, even though the Claude Console's **Allow API keys to perform sensitive actions** setting is enabled? Switch to an access token for these Admin API calls. When the tool has no way to accept anything but an API key, give it a personal key or service account key scoped to the organization.